**`/mcp` as the destination of two Claude Code messages**

`/mcp` is the Claude Code command that two messages in version 2.1.273 (September 15, 2026) pointed users to. The first was a new notification, shown when an MCP (Model Context Protocol) server disconnected in the middle of a session and automatic reconnection gave up. The second was an improved error for an MCP server whose sign-in expired mid-session, which now explained that `/mcp` was the way to re-authenticate.